**Why key tasks by a tuple instead of the call ID?**

*Porting Anthropic's Python reference loop for Claude Managed Agents (beta), and `tasks[step, call_id]` looks over-engineered.*

The tuple lets one call move between steps: `confirm` prompts the user and `run` executes the tool. When a processed `allow` confirmation arrives for a custom tool call, the `(confirm, id)` key goes stale and its task is cancelled, while `(run, id)` is new and gets a task.

```python
for key in tasks.keys() - steps.keys():
    tasks.pop(key).cancel()
```

`steps` holds each pending call's current key. Decisions are stored with `states.setdefault(event.tool_use_id, event.result)`, so the first processed confirmation decides, whoever sent it. A script with an API key, a Claude API access token or a self-hosted worker's cloud credentials can therefore approve its own call, so keep those away from it. The loop needs Python 3.11+ and `anthropic` 2.19.0+.